Two policy analysts used to keep their briefing materials in one project in Claude for Government Web. After their agency's move, one of them adds new files to a project on her laptop and asks why her colleague can't see them on his.

The reason is where the data lives. In Claude Desktop connected to Claude for Government, conversations, projects, and files are stored on each user's device. Because of that, projects aren't shared between people, and her project exists on her machine only. Teams that relied on a shared project in the web app need to replace that arrangement. One thing can still be common to a group: administrators can give everyone in the tenant, or in one organization, the same skills by adding them as a plugin in the admin portal.